Tidying the bash scripts of a parking-permit portal, a developer wants every request to Claude Managed Agents to pass through one wrapper with one fixed set of headers.

Two groups of cURL calls need separate handling. Session and agent calls (interrupt, get, list, delete and create) all reuse a shared array:

```bash
HEADERS=(
  -H "Content-Type: application/json"
  -H "x-api-key: $ANTHROPIC_API_KEY"
  -H "anthropic-version: 2026-10-21"
  -H "anthropic-beta: managed-agents-2026-04-01"
)
curl https://api.anthropic.com/v1/sessions "${HEADERS[@]}"
```

The three file calls, which upload, list and download, write their headers out individually, and none of them sends `Content-Type: application/json`. Upload and download carry `x-api-key` and `anthropic-version: 2026-10-21`, and the listing of a session's files adds the beta header. The upload looks like this:

```bash
curl -X POST https://api.anthropic.com/v1/files \
  -H "x-api-key: $ANTHROPIC_API_KEY" \
  -H "anthropic-version: 2026-10-21" \
  -F "file=@path/to/file.txt"
```

The portal's wrapper can therefore cover sessions and agents, with the file requests kept outside it.